The admin screen of a no-code chatbot builder has a dropdown for choosing a backup model. The options should change with the main model that the customer picks, but the model details that the developer fetches contain nothing about backups.

The Models API supplies this data in `allowed_fallback_models`, the field that lists a model's permitted fallback models. In the API reference it appears as `beta_model_info.allowed_fallback_models` on `beta/models`. The field depends on a beta: the request must send a `server-side-fallback` beta. The developer had sent only a `fallback-credit` beta, and that beta alone leaves the field out.

With the right beta in place, the dropdown can be filled from the response. The lookup works on the Claude API, Claude Platform on AWS and Claude Models on Google Cloud (Anthropic managed). It doesn't reveal the routing that `fallbacks: "default"` uses.